"Only people invited" is the setting that keeps a Claude project private on a Team or Enterprise plan. With it selected, the project's creator is the only user with access by default. The project's chats, project knowledge, and artifacts all remain inaccessible to other members of the organization unless those members are explicitly invited.